`power-bi-metric-reconciliation` belongs to Power BI Skills - Automations.app, a plugin in the Claude marketplace. The plugin's listing says the skill reconciles four kinds of Power BI report: cost, conversion, revenue, and ROI. Those reports are reconciled with two things that the description names, which are source exports and a metric contract.